After a Model Context Protocol (MCP) release ships, an SDK contributor feels that proposals sat too long before review and that SDK betas arrived late. She starts assembling her own timeline from issue dates to see whether she is right. The project already produces a document on these subjects: the release managers, the Maintainers selected to coordinate a release, publish a retrospective after each one.

An MCP release retrospective covers five topics. It looks at wait times in the review queue for SEPs (Specification Enhancement Proposals), readiness at soft freeze, SDK beta availability, critical fixes made after hard freeze, and the workload release managers carried while release cycles overlapped. Two of those topics, queue wait times and SDK beta availability, match her concerns directly.